Claude Code, Anthropic's coding tool for the terminal and supported IDEs, connects to an individual Pro, Max, or Ultra plan in three steps. First, confirm that the subscription is active. Second, install Claude Code. Third, when a login prompt appears during setup or first use, sign in with the same credentials used for Claude, which links the subscription to Claude Code. Anyone already signed in through a Claude Console pay-as-you-go (PAYG) account switches to the subscription plan by running this command inside Claude Code:

```
/login
```